**Why a second copy of your agent appeared**

You created a Claude API agent with `ant beta:agents create`, later described it in `agents/summarizer.md`, applied the file, and now have two agents. The original was never in `claude-lock.json`, and `ant apply` (`ant` CLI 1.30.0 and later) has no way to adopt resources missing from that lockfile. An agent built in the Claude Console would be duplicated the same way, with one exception. The Console offers a download that bundles a lockfile, so applying it updates the existing resources. That option is **Export as code**.